**What does the Data plugin in Claude's marketplace actually do?**

Data, listed in the Claude plugin marketplace at claude.com/marketplace/plugins/data, turns Claude into a data analyst collaborator. One plugin bundles four kinds of work: exploring datasets, writing optimized SQL for any dialect, building publication-quality visualizations, and creating interactive dashboards. The listing's short pitch is to write SQL, explore datasets and generate insights faster. Its listing page has an "Add to Claude" button, and the querying, charting and dashboard work all come with that single plugin.